After a merger, a theater box-office assistant has a PHP team and a Java team sharing one runbook for venues that bring their own storage bucket. A PHP developer asks why only half the field names copied from the Java example match her SDK.

The difference is a single letter. To create a customer-linked Enterprise Frontier Safeguards (EFS) workspace on Claude Platform through the Admin API, the Java and PHP SDKs spell the storage fields alike and capitalize the ID fields differently:

| Purpose | Java | PHP |
| --- | --- | --- |
| The venue's user profile ID | `userProfileId` | `userProfileID` |
| The registered bucket | `safeguardsStorage` | `safeguardsStorage` |
| The same bucket | `transcriptsStorage` | `transcriptsStorage` |
| The venue's key, if registered | `externalKeyId` | `externalKeyID` |

Java ends those names in `Id`, and PHP ends them in `ID`. The runbook can keep one line for the storage fields and needs a line per language for the other two.